**Get Eligibility List and Download Eligibility List (Claude API beta)**

Get Eligibility List reads one version of an eligibility list in the Claude API beta, and Download Eligibility List fetches that version's file from the same path with `/content` added. Only platforms that Anthropic has approved for this can call either one. After a download, compare the copy's length with the version's `file.size_bytes` and its SHA-256 with `file.sha256`, and download again if either differs.

```
GET /v1/user_profiles/eligibility_lists/{eligibility_list_id}
GET /v1/user_profiles/eligibility_lists/{eligibility_list_id}/content
```